`~~CRM` is the placeholder for the CRM category in the Enterprise Search plugin of anthropics/knowledge-work-plugins. No server is pre-configured for it: where the connector table in CONNECTORS.md shows included servers, the CRM row reads "not pre-configured". Salesforce and HubSpot are the two products listed as options for this category.